**Long date calculations and where they can go wrong**

Adding many days to a date, as in "what date is 379 days from January 13th, 1973," is the kind of calculation a reminder assistant must get right. Left to its own arithmetic, Claude is not always reliable at this, especially when the target lies many days ahead. The Claude Academy course "Claude with Google Cloud's Vertex AI" identifies the weakness as Claude's handling of time-based addition and builds an "add duration to date time" custom tool to address it.